**Q: Isn't claude-for-legal's employment-legal plugin limited to reviewing hires and terminations?**

No, it handles other employment law work too. Three of its commands go beyond those reviews:

```
/employment-legal:wage-hour-qa
/employment-legal:expansion-kickoff
/employment-legal:investigation-open
```

The first answers jurisdiction-aware wage and hour questions, routing a multi-state workforce question against the jurisdictions in your footprint, which are the states and countries where you have employees. The second applies when a new country is on the roadmap, and it plans the employment-law workstream for that international expansion. The third opens an internal investigation by creating the privileged workspace, starting the log and routing interviews.